**How do I check my converted ASM JSON for nesting mistakes?**

Run `validate_asm.py`, the script that the instrument-data-to-allotrope skill in the bio-research plugin (anthropics/knowledge-work-plugins) uses to check Allotrope Simple Model (ASM) output for nesting issues. The skill's Field Classification Guide gives this command:

```bash
python scripts/validate_asm.py output.json --reference known_good.json
```

Here `output.json` is the ASM file being checked, and `known_good.json` is passed through the `--reference` option. The guide treats nesting as critical because flattening fields directly onto measurement documents, when they should be wrapped in nested structures, breaks schema compliance and loses semantic context.